Amazon Bedrock's check on user profile IDs applies to the Claude requests that can carry one. On those requests, the ID goes in the request body and names the end customer that the request is attributed to. Bedrock answers a malformed ID with a `400`. When the request succeeds instead, you still haven't learned whether the ID matches one of the user profiles you created. For that reason, send only your own profiles' IDs, and do so only from AWS accounts you linked.